**My manager wants to know whether bigger moderation batches with Claude are a free saving. What do I tell her?**

Tell her they involve a trade-off. In batch content moderation, several user messages share one Claude API prompt and Claude assesses which should be moderated, as in Anthropic's Python example on `claude-haiku-4-5-20251001`. Increasing the number of messages per prompt can lower costs, but it might also lead to a slight decrease in quality. Finding the optimal size for your specific needs might therefore require some experimentation, so allow time to try a few sizes on your own content. You might also need to increase `max_tokens` in the API call to accommodate longer responses.